A logistics company has services written in several programming languages, each calling Claude through an SDK. Every team has wrapped its calls in a home-made retry function for declined requests, and the wrappers behave inconsistently.

Client-side fallback on Claude Platform is provided as middleware in the SDKs. It is one of the documented ways to let another model take over a refused request. The "Client-side fallback reference" lists the middleware's names and options in each SDK, states its retry rules, and explains how it differs by language. Each team should look up the name and options for its own SDK language, since what one service uses may differ in another. Before removing the wrappers, the teams read the retry rules and the language differences.